A bank account was connected in the first week by 62% of one specific group: customers new to QuickBooks who began in Claude. Anthropic gave this number on December 8, 2026, when it announced the QuickBooks in Claude plugin, which can help newcomers create an account and link their bank accounts and cards.